A security consultant has authorization to review a client's file parser and one short meeting with its owner next week. She wants to know what to ask, and she wants the agent to admit where the code leaves it guessing. The Claude Cookbook vulnerability detection agent (April 22, 2026, Python Claude Agent SDK, `claude-opus-4-7`) reserves the last part of its threat-model schema for exactly this:

```markdown
## 5. Open questions
- (things the code alone cannot answer: deployment context, which inputs are
attacker-controlled in practice, blast radius)
```

Blast radius means how far the damage reaches if the program is compromised. The recipe has the agent fill this list while drafting from code alone, and the list becomes the agenda for the interview with the application owner. The consultant brings those questions to the meeting, then feeds the answers back in a second turn so the agent can refine likelihood and impact.